**Checking what a status line script prints before relying on it**

You can see the output of a Claude Code status line script straight from a terminal by feeding it sample session data. The command below pretends that the model is `Opus`, the directory is `/home/user/project`, 25 percent of the context window is used, and the session ID is `test-session-abc`. This technique, testing with mock input, works because the script reads its JSON from stdin.

```bash
echo '{"model":{"display_name":"Opus"},"workspace":{"current_dir":"/home/user/project"},"context_window":{"used_percentage":25},"session_id":"test-session-abc"}' | ./statusline.sh
```